Lucía administers Microsoft 365 for a retailer whose Claude for M365 users on Bedrock direct need different AWS roles and regions by team. She has been maintaining a separate manifest per team, and the copies keep drifting apart.

One manifest is enough if the differing values live on the users. When gateway, Bedrock, or Vertex AI connection values vary per user, such as gateway URLs, regions, or AWS roles, she runs this command from the `claude-for-msft-365-install` plugin after initial setup:

```
/claude-for-msft-365-install:update-user-attrs
```

It writes the values as Microsoft Graph extension attributes. The manifest must set `entra_sso=1`, so that the add-in reads them at sign-in, where they arrive as claims in the user's ID token. Lucía stores only non-secret values there, such as `aws_role_arn` and `aws_region`, because extension attributes are directory data that colleagues can likely read.